Three times in one afternoon, a marathon organiser's registration assistant produced slightly different code to fill the same runner entry PDF. The developer had left the coding to Claude on purpose, reasoning that a capable model needs no ready-made program.

Claude's ability to write a script is not a reason to omit one from an Agent Skill, the package of `SKILL.md` instructions and bundled files that Claude loads when relevant. A pre-made utility script has four advantages. Results stay consistent across uses. The script is more reliable than generated code. No time goes to code generation. Tokens are saved, because the code doesn't need to be in context.

The developer writes the program once, bundles it, and tells Claude to run it:

````markdown
**fill_form.py**: Apply field values to PDF

```bash
python scripts/fill_form.py input.pdf fields.json output.pdf
```
````